`add_message()` is called twice per round in a tool use loop written with the Anthropic Rust SDK (beta): first with Claude's reply, then with `MessageParam::user(results)` holding the tool results. Both `params` and `reply` are declared `let mut` since each round reassigns them, and requests go out as `create(&params)`. Rounds repeat while the stop reason is `Some(StopReason::ToolUse)`.

```rust
let mut reply = client.messages().create(&params).await?;
while reply.stop_reason == Some(StopReason::ToolUse) {
    let results = reply
        .tool_uses()
        .map(|call| {
            let GetWeather { city } = call.parse_input()?;
            Ok(call.result(format!("It's sunny in {city}")))
        })
        .collect::<anthropic::Result<Vec<_>>>()?;
    params = params
        .add_message(reply)
        .add_message(MessageParam::user(results));
    reply = client.messages().create(&params).await?;
}
```